**Three kinds of response in an async tool loop on the Claude Messages API**

An async tool loop is application code that calls the Messages API directly, runs slow tools in the background, and sends their final results later. The SDK's tool runner doesn't support async tools, so the application interprets each response itself. Three situations come up, and each needs its own handling.

The simplest is a call to a quick tool. Claude requests a tool through a `tool_use` block in its response. When the work finishes right away, as with a `list_packages` tool that lists the packages in a repository, the application reads that block, does the work, and answers with a correctly formatted `tool_result` block. Such a call needs no background work.

A response can also hold more than one request. Parallel tool use is the name for Claude calling several tools in a single response, and some of those tools can be async. One response might therefore ask for both `list_packages` and a slow `run_tests` tool. The loop answers the quick call with its output. It answers the slow call with a running result, an interim answer given while the work continues, and later sends the final output as a late result.

The third situation is an early stop. A stop reason records why Claude's response ended, and some stop reasons, including `max_tokens` and `refusal`, end the loop early. The application should handle them. Slow calls may still be in progress at that point, so the shutdown code stops their work and ends each one with a `failed` result in the `messages` list that holds the conversation.